**Q: I care about cost and also about how long people wait. Do the effort-based savings on the Claude API slow things down?**

It depends on which lever you pull, because two of them move response time in opposite directions.

Lowering effort, which scales down Claude's thinking and tool-call depth on models that expose the parameter, makes runs faster as well as cheaper.

Re-running failures at higher effort adds time. In that pattern every task first runs at a low setting, and the ones that fail a test, checker or validator run again at a higher one. Wall-clock time doubles on those failed tasks, and that delay belongs in your comparison along with the checker's cost. When both speed and spend matter, report seconds beside dollars for each option you test.